A shell script at a municipal library drafts short blurbs for new books. Its author copied the request layout from an older Claude API project, with `model` in the body and an `anthropic-version` header, and now wants to aim it at Claude running on Google Cloud's Agent Platform.

That layout doesn't match the target. Claude Models on Google Cloud (Google managed), the offering in which Google operates Claude models as part of Agent Platform, exposes Agent Platform prediction endpoints instead of Claude API endpoints, and its request format differs in two places:

- The model is named in the URL, in a path containing `.../publishers/anthropic/models/{model}`.
- The version is a field in the request body, spelled `anthropic_version` with an underscore.

So the script's author moves `model` from the body to the URL and supplies the version as the body field `anthropic_version`.